Does changing Claude's instructions in the middle of a chat call for a beta header? It does not, as long as the model supports mid-conversation system messages, the `role: "system"` entries placed after a user turn (other models return a 400). In TypeScript, the history is spread first, the user's message follows, and the system entry closes the array, while the unchanged `system` block stays marked `cache_control: { type: "ephemeral" }`. The request is an ordinary Claude API `client.messages.create` call.

```typescript
await client.messages.create({
  model: MODEL_ID, // must support the feature
  max_tokens: 16000,
  system: [{ type: "text", text: STABLE_SYSTEM, cache_control: { type: "ephemeral" } }],
  messages: [
    ...history,
    { role: "user", content: userMessage },
    { role: "system", content: "Terse mode enabled - keep responses under 40 words." },
  ],
});
```